Marta runs a help-center bot and checks its replies by pasting them into a spreadsheet beside the approved answers, marking each row by hand. She wants a verdict that her script can count, along with a reason she can read.

The Claude Cookbook guide to retrieval augmented generation (RAG), published July 2, 2024, showed a pattern that fits: a Claude model acting as judge. In the recorded end-to-end evaluation, Claude 3.5 Sonnet compared each Generated Answer, written by Claude 3 Haiku, with a reference called the Correct Answer. The judge returned its verdict inside `<content>` tags, with the explanation first and a true or false flag second:

```
<content>
<explanation>The Generated Answer is correct. ...</explanation>
<is_correct>true</is_correct>
</content>
```

A failed answer carried `<is_correct>false</is_correct>`. Marta can tally the `<is_correct>` values for accuracy and read the `<explanation>` on each failure.